**A callback that accepts any state**

An OAuth callback that takes `code` from the query string and passes it straight to `exchangeCodeForToken(code)` accepts any `state` at all, so the parameter does nothing to stop Cross-Site Request Forgery (CSRF). The fix is a guard placed ahead of the exchange, which tests the returned state against the session's copy:

```javascript
if (state !== req.session.oauthState) {
  return res.status(403).send('CSRF detected');
}
```

Skipping this guard is the first of the common mistakes named on the OAuth state-parameter page of the Zoom plugin for Claude, in anthropics/knowledge-work-plugins.